Two conditions govern the Claude feature that skips the OAuth consent screen for an organization's connector users. The first concerns the customer, whose organization needs a Team or Enterprise plan. The second concerns the developer's directory listing, since Anthropic marks only Verified listings as supporting the feature. Both apply to Enterprise Managed Auth, which Claude also calls auto-connect.